**Questions and Answers on the Porkbun Plugin for Claude**

*Which areas does the plugin handle?*
The Porkbun plugin, which is Porkbun's official MCP (Model Context Protocol) server, works through the official Porkbun API. It lets an assistant register and manage domains and covers DNS, DNSSEC, SSL, email forwarding, the Porkbun marketplace, static hosting and webhooks.

*What do the hosting and webhook features involve?*
An assistant can provision Porkbun's Secure Static Hosting and deploy it. Webhooks are event notifications sent by a service, and the ones that an assistant can subscribe to through this server are signed.

*How does an assistant see how a domain is currently set up?*
The tools for reading configuration include `list_dns_records` and `list_dnssec_records` for records, `get_nameservers` and `list_glue_records` for nameservers and glue, and `list_url_forwards` for forwarding. Transfers are covered by `list_transfers` and `get_transfer_status`. The group also has `get_ssl_bundle` and `get_contacts`.

*Does every tool require credentials?*
No. Two kinds of tool, the documentation-search tools and the mock tools, work with no credentials.

*Can an agent's API key be restricted?*
Yes. Each key can have its own domain allowlist and IP allowlist, meaning lists of the domains and IP addresses that are permitted. The plugin's Claude marketplace listing says that these "let you scope a key to exactly what an agent should touch".